**Troubleshooting: The Source Document Does Not Fit in Claude's Context Window**

*Symptom.* A retrieval-augmented generation (RAG) pipeline uses contextual retrieval, in which Claude receives a chunk plus its source document and writes a short snippet situating the chunk. One document is too large for Claude's context window, so it cannot be sent whole.

*Why skipping the step is costly.* A plainly chunked piece in a vector database has no knowledge of its origin or of its relation to the rest of the document, and that gap can lower retrieval accuracy.

*Fix.* Send a reduced context instead of the full text. Include a few opening chunks, which often contain a summary or abstract, and the chunks directly preceding the target. The opening chunks convey the document's structure and the preceding ones supply immediate context, without overwhelming the prompt. In a document of nine chunks, for instance, chunk 9 can be contextualized using chunks 1 to 3 along with chunks 7 and 8.

Claude Academy's course on Claude with Google Cloud's Vertex AI shows this Python pattern, using two starting and two preceding chunks:

```python
num_start_chunks = 2
num_prev_chunks = 2

for i, chunk in enumerate(chunks):
    context_parts = []

    context_parts.extend(chunks[: min(num_start_chunks, len(chunks))])

    start_idx = max(0, i - num_prev_chunks)
    context_parts.extend(chunks[start_idx:i])

    context = "\n".join(context_parts)

    contextualized_chunk = add_context(chunk, context)
    retriever.add_document({"content": contextualized_chunk})
```

Here `add_context(chunk, context)` is the course's function that asks Claude for the snippet and returns it followed by the chunk. The newline-joined `context` takes the place of the full document in that call, and `retriever.add_document` stores each result under the `"content"` key.